**Q: If I start Claude Code with `--add-dir` pointing at a second repo, that repo's `AGENTS.md` gets picked up too, doesn't it?**

It doesn't. Under the agents-md mod, the built-in plugin that loads `AGENTS.md` as project instructions, directories added with `--add-dir` contribute no `AGENTS.md` at all. The engine, by contrast, can load the `CLAUDE.md` of those added directories. This is one of the listed points where the mod still differs from `CLAUDE.md` handling, and it holds in both modes of the `instructionFiles` option that load `AGENTS.md`: `claude-md-or-agents-md` (the default) and `claude-md-and-agents-md`.